Zencoder, a provider of AI agents for software engineering, decided to build an enterprise AI coding solution on a single platform. According to Anthropic's case study, Zencoder contributed its user experience across multiple IDEs, namely VSCode and the JetBrains suite, along with its 100+ integrations. The Claude side of the combination was Claude's agentic core and the inference capabilities of the Opus 4.1 model.